Once its configuration file is loaded, the launch-review skill in the product-legal plugin of Anthropic's claude-for-legal repository sets out the core of the work. Claude is to get the PRD (product requirements document) and related documents, then walk every category of the team's review framework. Each finding is calibrated against the team's calibration table, and a novel finding must be flagged explicitly. The result is a review memo in house format, and if a launch tracker is connected, a summary is posted to the ticket.